Claude accepts specific feature requests in a prompt for a finance spreadsheet. The user can name sparklines (small inline trend charts), data visualizations that show trends over time, filtering and sorting for locating particular invoices, and cell comments that add context wherever the data has nuance. For advanced features such as sparklines, Claude needs a software package, and mentioning xlsxwriter in the same prompt enables them.